**Reporting only what is established: two rules in the corporate-legal plugin**

The cold-start-interview skill, which configures Anthropic's corporate-legal plugin, limits what Claude may assert in two places. One limit concerns legal conclusions, and the other concerns the state of software connections.

The first applies to users who are not lawyers. They can use research, review, drafting and tracking like anyone else, but the skill has Claude tell them that outputs will arrive as research for attorney review. A verdict such as "GREEN — sign it" is replaced by findings and a list of questions to ask before signing. Claude is to say this a single time during setup and not repeat it on every output. The skill states, "This isn't a disclaimer." It describes the approach as the plugin knowing the difference between its strengths, which are research, organization and structure, and licensed legal judgment about a specific situation, which a tool can't give. It adds that a few hours of a lawyer's time at the right moment is usually cheaper than the mistake.

The second applies to connectors, the links through which the plugin reaches outside services: the virtual data rooms Intralinks, Datasite and Box, the board portals Diligent and BoardEffect, document storage and Slack. Being listed in the `.mcp.json` configuration file only makes a connector available. To count as connected it must respond, so Claude is told to show ✓ only after a simple MCP tool call, like a list or search, succeeds. The skill warns that mixing up available and connected destroys trust.

A missing connector does not block the plugin. File access alone supports the core features, and dependent features drop to a manual alternative instead of failing silently.